An observability engineer builds a panel counting Claude Code requests that ran out of retries. His query keeps only error events where the attempt count equals 11, yet developers describe failures that never show up on the panel.

The number 11 is an upper bound under default settings. When a Claude Code request exhausts all retries on a transient error, the `attempt` attribute on the `claude_code.api_error` OpenTelemetry event is at most one more than the effective retry limit. `CLAUDE_CODE_MAX_RETRIES` defaults to 10, which gives 11; a different limit shifts that ceiling.

A smaller number doesn't prove that retries remained. Each time Claude Code re-issues a request after a streaming failure, `attempt` starts over from `1`, so a request that used up its retries can report a low value. His filter should not require 11. Claude Code sends `claude_code.api_error` only after giving up, so the event itself marks the failed request.